**Q: While debugging our launcher I'd like to print each session's work secret, and maybe drop all of them into one shared env file for the containers. Any harm?**

Do neither. Inside a Claude Managed Agents self-hosted sandbox (beta), commands that the agent runs are able to read the worker's environment variables, so whatever you pass in is visible to the agent. A shared file would expose one session's credential to other sessions' sandboxes.

The work item's secret is the credential Anthropic issues for a single session. Give it only to the sandbox serving that session, as `ANTHROPIC_WORK_SECRET`, and never write it to a log. For debugging, print the session ID instead, and keep the list of forwarded variables short.